Noor publishes a Claude Code plugin whose skill sits at the plugin root. Users reported different invocation names depending on how they had installed it, because the name followed the folder it landed in. Her workaround was telling everyone what to call the directory.

Claude Code 2.1.94 (April 7, 2026) removed that need. It applies to plugin skills declared like this:

```json
"skills": ["./"]
```

Such skills began using the skill's frontmatter `name` as the invocation name instead of the directory basename, which gives a stable name across install methods. Noor puts the name she wants in the `name` field of the skill's frontmatter, the metadata block at the top of the file. The same release added support for the `keep-coding-instructions` frontmatter field in plugin output styles, so an output style in her plugin can include that field too.